**Could somebody change our Claude spend limits even though their IAM policy has no write actions?**

Yes, if they can open the Claude Console with the Admin role. On Claude Platform on AWS, an Admin session can change settings that sit outside IAM, such as spend limits for the organization and for each workspace.

The Admin role can also see request metadata on the **Logs** page. That comes on top of the organization-wide usage, cost and rate limits that both roles, Admin and Developer, can see on the pages that bypass IAM action checks.

Entry to the Claude Console is authorized by the IAM action `aws-external-anthropic:AssumeConsole`, which needs `Resource: "*"`. A session covers the whole organization, so reserve that action for principals who may see and act on all of it.